**Decision guide: Google Cloud keys in Claude Desktop on 3P**

An administrator connecting Claude Desktop on 3P (third-party) to Google Cloud meets two key prefixes and several sign-in groups. The questions below map a need to the managed-configuration keys that cover it.

**Do you need to name a Claude workspace?** The key for that is `inferenceAnthropicGoogleCloudWorkspaceId` (Claude workspace ID), and its sibling is `inferenceAnthropicGoogleCloudProjectId` (Google Cloud project ID). Both stand apart from the `inferenceVertex*` keys.

**Are you configuring Vertex AI?** The project goes in `inferenceVertexProjectId` (GCP project ID), the region in `inferenceVertexRegion` (GCP region), and the base URL in `inferenceVertexBaseUrl` (Vertex AI base URL).

**Which kind of Vertex AI credential setting are you looking for?**

| Need | Keys |
| - | - |
| Path to a GCP credentials file | `inferenceVertexCredentialsFile` |
| Google OAuth | `inferenceVertexOAuthClientId`, `inferenceVertexOAuthClientSecret`, `inferenceVertexOAuthScopes`, `inferenceVertexOAuthLoginHint` |
| Workforce Identity | `inferenceVertexWorkforceAudience`, `inferenceVertexWorkforceUserProject`, `inferenceVertexWorkforceAuthFlow`, `inferenceVertexWorkforceOidc` |

The Google OAuth keys hold, in order, the client ID, client secret, scopes and login hint. The Workforce Identity keys hold the audience, the billing project, the sign-in flow and the OIDC (OpenID Connect) identity provider.

Three of these keys refer to a project, which makes them easy to confuse. `inferenceVertexProjectId` is the GCP project ID for Vertex AI, `inferenceVertexWorkforceUserProject` is the Workforce Identity billing project, and `inferenceAnthropicGoogleCloudProjectId` belongs to the family outside Vertex AI. All of the keys on this page are in the Connection category and also work with the Admin Console.